An online bookstore's review-digest job is written in C# and references a 12.x release of the `Anthropic` NuGet package. Its developer is told to bring it onto Claude API version `2026-10-21`, budgets ten minutes, and installs the newest 12.x release he can find.

That update doesn't complete the migration. In the Anthropic C# SDK, the API version comes with the major version, and an application moves to a new API version by upgrading to a new major version. The first SDK version that uses `2026-10-21` is 13.0.0, so the job's package reference has to go from 12.x to 13.0.0. Any 12.x release continues to use the API version that was current when major version 12 was released. The guide "Migrating to API version 2026-10-21" explains how to carry out the upgrade.